# Test plan: authentication checks for the `anthropic` Python package 2.0.0

Version 2.0.0 of the Python SDK uses Claude API version `2026-10-21` and sends the API key as `Authorization: Bearer <key>`. These cases catch behavior that differs from v1.

**Case 1: a request meant to carry no key.**
`extra_headers={"X-Api-Key": omit}` leaves the key on the request. Switch to `extra_headers={"Authorization": omit}` and assert that the key is absent.

**Case 2: a request with a substitute key.**
`extra_headers={"X-Api-Key": other_key}` sends two keys. Use `extra_headers={"Authorization": f"Bearer {other_key}"}` and assert that only `other_key` appears.

**Case 3: a copied client with a new credential.**
Build a client from a config or profile, then pass another credential to `copy()` or `with_options()`. Expect the new credential to replace the old one, whatever kind each is. A base URL and headers supplied by the old config or profile leave with it, and the new credential's are used. Repeat with a base URL passed explicitly and expect it to survive.

**Case 4: a host with an active profile and federation variables.**
Pass no credential. Where `ANTHROPIC_CONFIG_DIR` was set or an `active_config` file existed, v1 chose the active on-disk profile ahead of the workload identity federation variables. Expect v2 to choose federation first. If the profile is still wanted, set `ANTHROPIC_PROFILE` and rerun.

**Case 5: a gateway that needs a token while the API needs a key.**

```python
client = Anthropic(auth_token=token, default_headers={"X-Api-Key": key})
```

Verify that the gateway drops its `Authorization` header before it forwards the request, since the Claude API expects one credential per request. TypeScript uses the same pattern with `authToken` and `defaultHeaders`.